**The `.lsp.json` format**

`.lsp.json` declares a Claude Code plugin's language (LSP) servers. Each top-level key is a server name that maps directly to its configuration, with no wrapper object around the map:

```json
{
  "gopls": {
    "command": "gopls",
    "args": ["serve"],
    "extensionToLanguage": {
      ".go": "go"
    }
  }
}
```

`command` holds the binary's name and `args` holds its arguments. `extensionToLanguage` must list at least one file extension, and every extension starts with `.`.